A `stop_reason` of `max_tokens` is handled differently depending on the turn's content in the Claude TypeScript SDK's beta tool runner (`client.beta.messages.toolRunner`). On a plain text answer with no `tool_use` block, the loop simply ends and the runner returns the truncated text as the final message. When the turn does carry a `tool_use` block, the application must stop before the tool executes, because its input may be cut off.

```typescript
const message = await messageStream.finalMessage();
const hasToolUse = message.content.some((b) => b.type === "tool_use");
// max_tokens && !hasToolUse: the loop ends with the truncated text
```